Each month, a controller at a hotel group watches her analysts rebuild the same reports by hand while the forecasts keep missing. Asked to propose one AI trial for her department, she wants to know what finance teams use such tools for. Anthropic's Enterprise AI Transformation Guide lists finance among the key and popular areas for AI pilot projects and describes three uses: finance functions streamline analysis, automate reporting, and improve forecasting accuracy. The guide says they do this with agentic tooling, and it names Claude for Financial Services as its example. Her two complaints, manual reporting and inaccurate forecasts, match two of those three uses. The guide advises picking pilots where current pain points and the potential for sustained improvement are clear, so she could frame her proposal around reporting or forecasting.